Ending a capture of raw share frames with the Zoom Meeting SDK on Windows has two parts in the Zoom plugin's example (partner-built, hosted in Anthropic's knowledge-work-plugins repository). The `IZoomSDKRenderer` is detached from the sharing user first. After that, the share renderer delegate is told to stop writing frames to its output file. Each part runs only if its pointer is non-null.

```cpp
g_shareRenderer->unSubscribe();
g_shareDelegate->disableFileOutput();
```

These two calls, in that order, make up the function `stopShareCapture()`.